**Troubleshooting: failures that look like successes or give no cause (Claude Agent SDK for TypeScript)**

*Symptom: a turn failed, yet the job was recorded as completed.*
The `terminal_reason` field says why a turn ended. Before version 0.3.204, a turn that died after exhausting API retries, or after giving up on malformed tool use, reported `completed`, and results for budget or structured-output exhaustion had no `terminal_reason` at all. Version 0.3.204 added `api_error`, `malformed_tool_use_exhausted`, `budget_exhausted` and `structured_output_retry_exhausted`. Commands consumed by such turns switched from `command_lifecycle` state `completed` to `cancelled`.

*Symptom: an `is_error` result has no reason after a deferred tool call was resumed.*
This was the earlier shape when the resume found that the tool was gone, and lifecycle sweeps read it as a clean completion. Version 0.3.204 named the case `tool_deferred_unavailable`. It also added `turn_setup_failed`, for a turn-input builder that threw before the turn started. Both count as dead turns, so the commands they consume report `cancelled`.

*Symptom: the child process failed and the error shows only an exit code.*
Check that the SDK is at 0.3.211 or later. That release added the CLI's stderr output to process-exit errors, so the error states the actual cause.

*Symptom: a hand-copied list of rate-limit message prefixes has to be maintained.*
Version 0.3.211 exported prefix buckets, `USAGE_LIMIT_ERROR_PREFIXES` and its siblings, for classifying rate-limit messages. They were released as `@alpha` exports.